**Did the founder of Audience Strategies really say he rarely has to explain things to Claude?**

Yes. David Boyle, who founded Audience Strategies, is quoted in Anthropic's case study on the company as saying, "With Claude, I rarely need to explain anything. It just works." He made the remark while describing why the company chose Claude after evaluating multiple AI models. Boyle also said that Claude "feels smarter in ways that matter to our work—researching, thinking, making decisions, and understanding the world." Audience Strategies uses Claude Enterprise to research and write the annual "State of Electronic Music" report on the UK's electronic music sector.